**Hi! Our bot's instructions barely ever change, but we refresh its reference documents every morning. Can Claude cache those two things on their own schedules?**

Yes, with two explicit breakpoints in Claude API prompt caching. Each `cache_control` marker ends a cached segment, so sections that update at different frequencies can be cached independently (Python SDK argument):

```python
system=[
    {"type": "text", "text": instructions, "cache_control": {"type": "ephemeral"}},
    {"type": "text", "text": daily_documents, "cache_control": {"type": "ephemeral"}},
],
```

Updating `daily_documents` invalidates that segment and everything after it, while the `instructions` segment stays valid. Multiple breakpoints also give you explicit control over what is cached when optimizing cost. The pattern fits retrieval-augmented generation (RAG) applications with large document contexts, agent systems using multiple tools, long-running conversations, and applications that optimize different parts of the prompt independently.